**Handling the generated Zoom Meeting SDK signature**

The signature that a Zoom Meeting SDK app generates should be created on the server and should have a short lifetime. It is a value for runtime only and is not one of the standard keys in the `.env` file. This guidance comes from the meeting-sdk skill of the partner-built Zoom plugin for Claude (GitHub repository anthropics/knowledge-work-plugins), which calls the generated signature `MEETING_SDK_JWT`.